**Q: List User Activity in the Claude Enterprise Analytics API shows skill use under `sessions` on a day with no session. Bug?**

It is expected for chats reached by the Chat and Cowork unified session rule announced November 20, 2026. In `chat_cowork_unified_metrics`, skill and plugin use counts in the `sessions` object even on a day with no session.

Tool actions and file edits count in `sessions` during the session, which runs from Claude's first successful Bash command, file creation, or file edit on a UTC day until that day ends. `action_count` and `file_edit_count` can be higher or lower as a result. Artifact counts can move between the `chat` and `sessions` objects.